**Q: A few entries in my Claude batch results say `"expired"`. If I check again later, will they fill in?**

Don't wait on them. In the Message Batches API, which processes Messages API requests asynchronously, a request with result type `"expired"` needs to be resubmitted. With the Python SDK, gather the affected `custom_id` values, the labels you assigned to each request:

```python
expired_ids = [
    result.custom_id
    for result in client.messages.batches.results(message_batch.id)
    if result.result.type == "expired"
]
```

`client` is `anthropic.Anthropic()` and `message_batch` is the batch you created. Look up your original requests by those IDs and send them again, for instance in a new `client.messages.batches.create(requests=[...])` call. The type is set per result, so only the expired requests need this treatment.